**Assigning `managed` on an invite versus on an existing member: different scopes?** *I guessed that one route might get by with just `write:members`, since it handles both invites and role changes.*

Neither route does. To assign the `managed` role in Claude Enterprise, an Enterprise Admin API key needs both `write:members` and `write:rbac_groups`, and that holds for a role change and for an invite alike.

Your guess about `write:members` is right as far as it goes: the scope changes member roles and creates invites. The `managed` role adds a requirement for `write:rbac_groups`, the scope that creates, renames, and deletes groups and adds or removes their members. Neither is a Compliance API scope, so the primary owner has to select them.